A procurement analyst at a logistics company has been asked to find a work-management tool whose AI features run on Claude, and she wants to know how one candidate describes itself before she books a call. The Claude Marketplace has a listing for monday that gives her this. It carries the label "AI Workspace" alongside the words "Powered by Claude". The listing sums the product up in one line: "Plan, run, and deliver every team's work, with AI and agents that drive business results." She records that line in her comparison sheet as the listing's own description. The listing also shows a "Request to buy" option, which she notes for later.